**Q: Has anyone measured whether moving a short status line actually rescues Claude's prompt cache? It sounds like folklore.**

Anthropic tested it. A status line of just 25 tokens, placed at the front of the system prompt, made each request write the whole conversation to the cache. When the same line was moved to the end of the newest user turn, the cache read stayed intact.

The mechanism is the prefix match: the cache compares requests byte for byte in the order tools, system prompt, messages, and a difference invalidates all that comes after it. A line that changes at the top of the system prompt sits ahead of every message. If you move yours, also leave the old status lines in earlier turns untouched.